A unit of work, in Anthropic's guidance on measuring Claude Code's impact, should be defined before counting, because a typo fix and a feature release are each one pull request (PR). Anthropic advises counting merged PRs of a defined class. Labels such as hotfix or feature release, the ticket ID and whether Claude was involved make those PRs easy to find in existing systems. Some units are not PRs at all, for example a service cutover or an incident closed at its root cause. The rule stays the same: "count one finished thing, where it lands."